**Keeping Claude away from labeled files that a user can open**

An administrator may want Claude kept out of certain files although the person using Claude Desktop has ordinary permission to read them. If those files carry a Microsoft Purview sensitivity label, the local Microsoft 365 connector can block them through its label list, the `sensitivityLabels` setting. Versions of Claude Desktop before 2.37337.1 ignore that list. The organization still needs its own access controls in place, since the list leaves some files and surfaces unchecked and is no substitute for them.